A connect token is stored during a Claude Enterprise MCP tunnel domain or ID correction only where the install's token is absent from the correct tunnel's page. An Owner (Owner or Primary Owner) then supplies a new one from that page. If the token is already listed there, the step is skipped. An added host waits to store its token until a later step calls for it. Research preview tunnels follow these steps only on release 3.0.0 or later.